The Cortellis Regulatory MCP is the connection between Claude and Insira's global regulatory content. In the Claude marketplace it is listed under the name Cortellis Regulatory Intelligence. Insira's listing characterizes the content that the connector reaches as "trusted, human-curated", a description that comes from the listing itself.